A small-group coordinator wants study material that follows Sunday's sermon. The same week, the youth leader asks for something to post online, and an older member asks for a daily reading. Nobody on staff has the hours to write all three.

Pulpit AI's multi-format content feature answers these requests from one starting point. With Claude, a single sermon can be transformed into devotionals, social media posts, e-books, and discipleship materials, according to Anthropic's case study of the company.

The coordinator's groups could use the discipleship materials, the youth leader could take the social media posts, and the older member could read the devotionals. To get them, the pastor uploads the sermon to Pulpit AI, which returns 20+ pieces of content from that one upload.